Noor writes grant proposals for a nonprofit and drafts them in Claude Code. She starts each session by pasting a paragraph asking Claude to act as an editor rather than a programmer.

A custom output style replaces that paste. An output style sets Claude's role, tone, and response format for a whole session, and a custom one is a Markdown file with frontmatter for metadata followed by the instructions for Claude. She saves hers in `~/.claude/output-styles`:

```markdown
---
name: Grant editor
description: Edit proposals for clarity
---

Act as an editor of grant proposals. Suggest shorter sentences and plain wording.
```

The file name becomes the style name unless `name` is set in the frontmatter, so this style is called Grant editor. In the VS Code extension she could also create the file from the **Output styles** menu instead of writing it by hand, which requires Claude Code v2.1.261 or later.